`data`, `has_more` and `next_page` form the outer layer of the JSON object that the Claude Code Analytics API (part of Anthropic's Admin API) sends back from `/v1/organizations/usage_report/claude_code`. The usage records themselves sit in the `data` array. The boolean `has_more` tells the client whether another page of records exists, and `next_page` carries the opaque cursor for requesting that page. In the documented example, where everything fits on a single page, the object closes with these two lines:

```json
"has_more": false,
"next_page": null
```